Intune error codes 225, 203 and 200 are how Anthropic support may refer to the cause of sign-outs in Claude for Intune, the managed Claude app for iOS on Enterprise plans. Code 225 means no policy, 203 means consent, and 200 means no license. Admins contact support when employees are still signed out after troubleshooting the Microsoft Intune and Entra setup. The request should include the employee's email address, the time they tried to sign in with its time zone, and the app version.